Before recommending a hiring tool to her board, the owner of a chain of garden centers asks who else already uses it and for what. For Fountain, the frontline workforce management platform, Anthropic's customer case study names two customers, Clear and Sweetgreen, along with unnamed others. Fountain partnered with Anthropic to build an AI-native Frontline Operating System, and the study says this collaboration lets those customers use Claude's AI capabilities for three jobs involving their frontline workers. The first is automating high-volume hiring. The second is streamlining onboarding. The third is improving retention. The customers reach Claude through Fountain's platform, which Claude powers, so her comparison covers the stages from application through keeping a worker on staff.